**What happens when Seer is unavailable**

An organization without Seer available still gets a triage report. In that case the agent gives up retrying and continues with model hypotheses that are clearly labeled as such. Readers can tell which situation applied because the single-page report says outright whether Seer was available, alongside evidence, root cause and remediation guidance. The Seer request itself is a call to `analyze_issue_with_seer`, made for the top issues by the Sentry triage agent, a Claude Managed Agents quickstart in anthropics/claude-quickstarts.